A dental-supply distributor enters orders into an old desktop program with no API. A developer already has Claude operate it through screenshots and clicks, using the beta version `computer_20251124`, but a long form means many small steps and she would like several handled at once.

The computer use tool left beta on the Claude API on August 19, 2026, as the `computer_toolset_20260801` toolset. It needs no beta header and supports batch actions, meaning several actions in one turn, which suits her forms. The `zoom` capability is enabled by default, and each member of the toolset can be configured through `configs`. At release it was available for Claude Fable 5, Claude Mythos 5, Claude Opus 5, Claude Sonnet 5, and Claude Opus 4.8.

Earlier beta versions remain available, so her current integration is not forced to move. Upgrading takes more than swapping a name: the request shape and the tool handling both change.